**From `{"ci` and `ty": "Paris"}` to a parsed object**

Suppose a streamed weather call from the Claude API arrives as two pieces, `{"ci` and `ty": "Paris"}`. Neither parses alone, but joined they give `{"city": "Paris"}`. An application therefore collects every piece and attempts a single parse when the block closes. That attempt can still fail if fine-grained tool streaming is on, since its output may be invalid JSON, so it needs a guard. The pieces are the `partial_json` values of `input_json_delta` events, and the closing signal is `content_block_stop`.